**Manual and automatic paging over beta files in Ruby**

Code that walks through beta files with `auto_paging_each` needed no edits when Anthropic's Ruby SDK reached 1.67.0 on 2026-08-27. Manual paging is what changed. The `before_id:` and `after_id:` arguments gave way to `page:` and `ids:`, and the result carries `next_page_` in place of `has_more`, `first_id` and `last_id`, with `data` kept. The cause is a new return type for `client.beta.files.list`: `Anthropic::Internal::PageCursor` took over from `Anthropic::Internal::Page`.

```ruby
# Before 1.67.0: Page        data, has_more, first_id, last_id   before_id: / after_id:
# Since 1.67.0:  PageCursor  data, next_page_                    page: / ids:
```